**Can I make 30-day retention apply only to my Claude Fable 5 calls and leave the other models in that workspace at zero retention?**

No, the setting follows the workspace. When an organization with legacy zero data retention (Legacy ZDR) enables 30-day retention for a workspace so that it can use Covered Models such as Claude Fable 5, retention covers that workspace's requests to every model. Other workspaces in the organization keep Legacy ZDR, so send requests that should stay at zero retention from one of those.

Be careful with the default workspace. Some apps let people sign in with a Claude Console account without choosing a workspace, and their requests fall back to the default one. Enabling 30-day retention there can cover those requests too. Choosing a different workspace avoids retaining them.